A developer at a university is adding a settings tab to an internal admin dashboard that already lists organizations, roles and groups from Claude's Compliance API. She remembers a separate permission for settings and wonders whether the new tab needs a second key.

It does not. The settings endpoint requires `read:compliance_org_data`, the same scope (key permission) as the other Compliance API organization endpoints:

```text
GET /v1/compliance/organizations/{organization_id}/settings
```

The read-only audit scope `read:org_audit` is accepted as well. The separate permission she remembers, `read:compliance_org_settings`, is retired and authorizes no request. Her Compliance Access Key already carries `read:compliance_org_data`, so the retirement does not affect it, and she can send the same key in the `x-api-key` header for the settings call.